# What Claude can and cannot do through the Telegram plugin

The Telegram plugin, `telegram@claude-plugins-official`, is one of Anthropic's channel plugins in the anthropics/claude-plugins-official repository. It joins a Telegram bot to Claude Code through an MCP server. That server logs into Telegram as the bot, passes each message sent to the bot on to the user's Claude Code session, and supplies Claude with three tools for acting in the chat.

The first tool, `reply`, sends to a chat. It takes `chat_id` and `text`, plus two optional inputs: `reply_to`, a message ID that produces native threading, and `files`, absolute paths for attachments. Text is chunked automatically, and files follow the text as separate messages. Images in `.jpg`, `.png`, `.gif` or `.webp` format go out as photos with an inline preview, other types go out as documents, and each file may be at most 50MB. The tool returns the ID or IDs of what it sent.

The other two tools act on existing messages. With `react`, Claude adds an emoji reaction to a message by ID, but only emoji on Telegram's fixed whitelist are accepted. With `edit_message`, it changes a message that the bot itself sent earlier and no one else's, which suits a "working…" note that is later replaced by the result. The typing indicator is automatic: an inbound message triggers it, and Telegram shows it while the assistant works on a response.

Nothing in the set reads backward. Telegram's Bot API exposes neither message history nor search, so the bot sees messages only as they arrive, and there is no `fetch_messages` or `download_attachment` tool. Photos are therefore downloaded eagerly on arrival, since they can't be fetched later. According to the plugin's README, the assistant will ask the user to paste or summarize earlier context when it needs it.